An allowlist that Viktor wrote for his drone-inspection project's Claude Code setup matches any tool whose name ends in `search_docs`. He meant it to pick out Anthropic's documentation search, but a mapping vendor's MCP server exposes a tool with the same ending, and the agent has been sending Claude API questions there.

The tool name cannot settle which server is which. A tool belongs to the Claude Platform docs MCP server only if its server's name contains `claude-platform`, and a `search_docs` tool from any other server is not one of that server's tools. In Claude Code, the full name starts with `mcp__` followed by the server name:

```
mcp__claude-platform-docs__search_docs
```

Viktor rewrites his rule to inspect the server part of the full name and to accept a tool for Claude docs lookups only when `claude-platform` appears there.